Hana's code is scattered. A hobby project lives on her Windows laptop, a service lives on a rented server, and her work repository sits inside a Linux distribution running on Windows. She wonders whether Claude Code can reach all of them from one app.

In the Claude desktop app's **Code** tab, the environment selector, the first control in the row under the prompt box, decides where a Claude Code session runs. It offers **Local** for a folder on her computer, **Cloud** for sessions that continue after the app closes, **SSH** for a remote machine once she has added a connection, and, on Windows only, **WSL** for a WSL 2 distribution. Hana picks the matching entry per project. A Pro, Max, Ultra, Team, or Enterprise subscription is required.